**How should I structure clients if some calls use `fallbacks`?**

*Planning ahead in Python: most calls will rely on the Claude SDK's refusal retry middleware, but a few set the `fallbacks` parameter on the request. One shared client, or several?*

Use two. Client-side fallback is beta middleware that you set once on a client, and it retries refused requests on the models you list. Any request that sets `fallbacks` raises an error when it passes through a client with that middleware. Send those requests from a client that has no middleware:

```python
from anthropic import Anthropic, BetaRefusalFallbackMiddleware

retrying_client = Anthropic(
    middleware=[BetaRefusalFallbackMiddleware([{"model": "claude-opus-4-8"}])],
)
plain_client = Anthropic()
```

Route requests that set `fallbacks` to `plain_client`, and send the other beta Messages calls through `retrying_client`.